# Comparison: common shortcuts and the QuickDesign skill's rules

The QuickDesign skill, a Claude Code plugin in the anthropics/claude-plugins-community repository, rejects several shortcuts in preparing scripted AI video. Each row sets a shortcut beside the skill's rule and its stated reason. A segment is one generated clip, and CTA means call to action.

| Shortcut | Rule in the skill | Reason given |
|---|---|---|
| Summarizing the script as "speaking enthusiastically" | Quote the script | Seedance, Kling and Veo3 with native audio generate dialogue that matches the quoted speech, while a paraphrase yields ambient sounds or wrong content. |
| Rounding to 5, 10 or 15 seconds | Pick the tightest fit | Seedance 2.0 takes any integer from 4 to 15, or `"auto"` to let the model pick. |
| Treating 1 second as the minimum | Use at least 4 seconds | The lower bound on Seedance 2.0 is 4, not 1. |
| Using Seedance 1.x | Always use 2.0 | The legacy version accepts only 5 or 10 seconds. |
| Padding to "be safe" | Add 1-2s only for a meaningful gesture or beat after the speech (about 1s for a turn to camera) or for about 1s of visual breath on the closing CTA | Seedance fits the audio to the requested duration, so spare time turns into dead air or stretched mouth movement. |

The skill puts a price on the rounding shortcut with a 60-word script, which is 30s of speech. After a first segment of 28 words at 14s, the remaining 32 words would need 16s, over the limit, so they become two segments of 16 words at 8s each. That plan costs 1200 credits. Setting all three segments to 15s costs 1800 credits, which is 600 more.